A legal team that wants to know when a new regulation leaves a gap in its own policies, without an alert for every commissioner's speech, is the case that Anthropic's claude-for-legal repository addresses with one of its plugins. That plugin monitors feeds, compares incoming regulations with the team's policy library, reports gaps and learns what the user counts as material. Its wiring covers CourtListener, direct feeds from regulators and the Federal Register API. It is called the Regulatory Counsel Plugin, and its name in the repository is regulatory-legal.